The Twelve Data connector for Claude supplies OHLCV prices, meaning open, high, low, close and volume figures, in both real-time and historical form. Its Claude marketplace listing names six kinds of instrument for this price data: stocks, forex pairs, cryptocurrencies, ETFs, commodities and bonds. The coverage is given as 50+ global exchanges.